One tool, and no more, is listed for the Claude marketplace plugin that brings industry experts' context and insights into financial and business analysis. The plugin is Third Bridge, which offers queries of its Library of expert content and data, and the single tool shown for it on claude.com has the identifier `third_bridge_content_query`.